A bare mapping such as `{"latitude": float}` states an input's type but not its meaning. To attach a description to a single field of a custom MCP tool in Claude's Python Agent SDK, wrap the type in `Annotated` with the text as the second item:

```python
from typing import Annotated

input_schema = {"latitude": Annotated[float, "Latitude coordinate"]}
```

The `tool()` decorator reads this wrapper in simple type mappings like the one above, and equally in TypedDict class schemas.